**Expired helper token in the middle of a Claude Code session**

*What happens when the token from my MCP header script expires mid-session? Manual reconnect?*

Usually you don't have to step in. When a tool call to an MCP server that has a `headersHelper` (the command that generates its headers) comes back with `401 Unauthorized` or `403 Forbidden`, Claude Code runs the helper again, reconnects using the new headers, and tries the call one more time. The re-run is still subject to the trust rule for project and local-scope servers.

There is a single retry. Only when that second attempt fails as well does Claude Code mark the server in `/mcp` as needing authentication.